**Two questions for whoever runs the server**

A developer who builds agents on a colleague's self-hosted Claude Managed Agents server has two things worth asking. The first is which inference provider sits behind it, because certain fields used to define an agent's model, system prompt and versions hinge on that provider. The second applies if the agent will pass work to other agents: the operator's settings may restrict or disable dynamic workflows.